**Decision guide: matching symptoms to causes in the long-horizon coding agent demo**

Anyone adapting anthropics/riv2025-long-horizon-coding-agent-demo, the archived repository from the AWS re:Invent 2025 demo, can use the cases that its LEARNINGS.md records. The agent runs in a container on AWS Bedrock AgentCore and works from GitHub issues.

**If CloudWatch shows no container logs although IAM permissions are fixed, compare log group names.** AgentCore creates `/aws/bedrock-agentcore/runtimes/<RUNTIME_ID>-DEFAULT`, where `<RUNTIME_ID>` is the AgentCore runtime ID. The demo's Makefile had pointed OTEL log export at the same path without `-DEFAULT`. Routing is done by the ADOT sidecar from the `x-aws-log-group` header, so the wrong name meant that no logs ever arrived.

**If `check-session-health` is denied access, look at its credentials.** This job in `issue-poller.yml` reported:

```
AccessDenied: User ... is not authorized to perform: cloudwatch:GetMetricStatistics
```

It was the only workflow job that lacked `role-to-assume`. It therefore acted as the IAM user directly, and that user's permissions were limited to `sts:AssumeRole` and `sts:TagSession`.

**If the agent's subprocess cannot find its prompts, check which repo was cloned.** Cloning the original harness repo supplies them, because `prompts/` is committed there. A separate target repo, which is the intended deployment pattern, is typically thin and contains only `.github/` workflows. The prompts then exist in the Docker image at `/app/prompts/`, but the subprocess's working directory is the clone that lacks them.

**If old state seems to remain after `make reset`, inspect EFS.** EFS is the storage at `/app/workspace/agent-runtime` that persists across container restarts. The command removes the git branch, the SSM parameters and the S3 buckets, and nothing on EFS. A stale `agent_state.json`, the file that holds the agent's desired state, is still there afterwards.